An internal tool at a marketing firm estimates "hands-on work" as actions per session for each employee. One day it throws a divide-by-zero error on a copywriter who has skill use recorded and no session.

That row is valid. Under the session rule that the Claude Enterprise Analytics API introduced on November 20, 2026 for Chat and Cowork unified, List User Activity counted skill and plugin use in the `sessions` object of `chat_cowork_unified_metrics`, even on a day with no session. The tool should guard against a zero session count and still keep the row.

The numerator shifted too. Tool actions and file edits counted in `sessions` during the session, so `action_count` and `file_edit_count` could be higher or lower than before. The rule reached chats gradually.